The clinical-trial-protocol skill in Anthropic's life-sciences GitHub repository uses two kinds of physical examination in protocol Section 8.2. A complete physical examination covers all body systems and is scheduled at the baseline visit and the final visit. A directed physical examination takes place at interim visits and concentrates on findings related to the study intervention.